**Who pays when someone tags Claude in Slack: the company or the person asking?**

With Claude Tag, it depends on where the work happens. Channel work and group direct message (DM) work bill to your organization's usage balance. A spend limit caps how much of that balance Claude Tag can draw each month. On a Team plan, Claude Tag won't answer in channels until the usage balance is funded.

One-to-one DMs from someone who has connected a Claude account are the exception. Those bill to that user's own seat, the same as the rest of their claude.ai usage. A workspace member who hasn't connected an account, other than a Slack guest, can DM one-to-one on the organization's balance, but only for a limited time.